The side panel and full screen are two places where Claude can show an MCP App. Either one gives an embedded site, a website that the app's view loads in an `<iframe>`, more room than the conversation offers. Showing the app full screen is separate from the browser call `Element.requestFullscreen()`, which a developer should plan to see fail in views and in embedded sites.